**Auto-approving sandboxed Bash commands in the TypeScript Agent SDK**

Bash commands in a TypeScript Agent SDK session can be approved automatically while the sandbox is enabled. From Agent SDK v0.3.324 onward this is opt-in, since the controlling setting is `false` by default in those releases. To opt in, add it next to `enabled: true` in the `sandbox` option of `query()`:

```typescript
sandbox: {
  enabled: true,
  autoAllowBashIfSandboxed: true
}
```

The `SandboxSettings` type declares the setting as the optional boolean `autoAllowBashIfSandboxed`.